**When long-deferred migrations become executable roadmaps**

Legacy migrations that customers put off for years, because of cost, risk and specialist shortages, are now treated as realistic options, framed as executable transformation roadmaps instead of open-ended risks. That shift, more than any gain in speed, is what Anthropic's case study identifies as the most meaningful change for the customers involved. The company delivering these projects is LG CNS, LG Group's IT services arm, and its modernization work is built on Claude Code.